An admin token exported to `ANTHROPIC_AUTH_TOKEN` goes unused by the `ant` CLI and the Claude SDK if an API key is still present in the shell's environment, since both prefer the key. Remove the key, and all calls from that shell carry the exported token, no matter which `ant` profile is the active one. The variable to clear is `ANTHROPIC_API_KEY`, with `unset ANTHROPIC_API_KEY`.